`compaction_block_misplaced` is the 400 error that the Claude API returns when summarized messages remain in front of an on-demand `compaction` block. On-demand compaction (beta `compact-2026-09-04`) produces this block as a signed summary of a conversation, and the block must come first in `messages`. Two placements are valid: an `assistant` message of its own, or the first content block of the first message, whether that message has the `user` or the `assistant` role.